**What a custom `/model` row shows when you give only the model**

A custom row in Claude Code's `/model` picker needs just one field, `model`. Left at that, the row takes the built-in name as its title if Claude Code knows the model, falls back to the raw model ID if it doesn't, and gets a generic second line. Adding `label` and `description` replaces those defaults, and `behavesAs` (v2.1.257 or later) is a third optional field. These rows form the `options` array of the `modelPicker` object (v2.1.242 or later), whose other field is the optional Boolean `replaceBuiltInOptions`.

```json
{ "model": "us.anthropic.claude-sonnet-4-6", "label": "Sonnet (production)", "description": "Day-to-day work" }
```